**A handover conversation about a Claude Opus 5.6 report generator**

Priya was taking over a service that drafts weekly reports through the Claude API, and Marco had just moved it to Claude Opus 5.6.

"The configuration says `claude-opus-5-6`," Priya said. "How do aliases and snapshots come into that?"

"Read 'Model IDs and versioning' in the Claude Platform docs," Marco replied. "It explains how model IDs, aliases, and pinned snapshots work. If we ever deploy on Amazon Bedrock (bedrock-runtime), the string there is `global.anthropic.claude-opus-5-6`."

She scrolled to a deleted function. "What did this do?"

"Prefill. We wrote the first words of the model's reply ourselves so every report opened the same way. On Claude Opus 5.6, prefill is one of the settings that can make a request fail with a 400 error, so I took it out. The migration guide's 'Request requirements' section covers it along with the other settings of that kind."

"The product manager keeps comparing our drafts with what she gets on claude.ai. Can I see the instructions the model has there?"

"Yes. A system prompt is the standing set of instructions given to the model, and the one Claude Opus 5.6 uses on claude.ai and the Claude apps is published at https://platform.claude.com/docs/en/release-notes/system-prompts/claude-opus-5-6."

"She also asked how the model was evaluated for safety."

"That is a different document with a similar name, the system card. It records Anthropic's safety evaluations and deployment decisions for Claude Opus 5.6, and it lives at https://www.anthropic.com/document/claude-opus-5-6-sonnet-5-6-system-card."